**Q: My build takes a long time. Am I stuck with a hard cutoff on commands when Claude Code runs in the cloud?**

There are timeouts, but they're defaults and you can change them. In a Claude Code cloud session (a session that runs on cloud infrastructure), two things come with a default timeout: the commands Claude runs, and SessionStart hooks. Hooks are scripts that run at session lifecycle events. If a slow build or a lengthy SessionStart hook needs longer than the default allows, adjust the timeout for it. Setup scripts, which you configure in the cloud environment, follow a different time rule: a setup script gets cached only if it completes in roughly five minutes.